**Asked for 100 Safety Cases, received 12. That's the last page, yes?**

Not necessarily. The number of items tells you nothing about whether the list is done. Claude Platform's Safety Cases API (beta, part of the Compliance API) can return a short page, or an empty one, while `next_page` is still set.

The only stop signal is `next_page` equal to `null`. Until you see that, take the `next_page` value from the response, send it as `page` in the next request, and continue. If your code exits on `len(data) < limit`, it can drop results. The rule is the same when you list Safety Notices, Anthropic's messages about your cases or organization.